`eval/replay.md` in Anthropic's On-Call Kit (anthropics/oncall-kit) defines how a team tells whether the kit is working, at two levels. Per incident, every diagnosis must carry evidence links, the human cross-examines it, and within the hour the metrics either return to baseline or they don't. Per playbook, held-out historical incidents are replayed and graded. Teams track agreement rate, time-to-first-response and escalation rate over time, and re-run the replay after any substantial playbook change.